Before applying for a New Zealand community grant, an applicant should always check the funder's own website, because deadlines and criteria can change. All Too Human gives this advice in its Claude marketplace listing for Community Funding NZ, where it also says that its own crawler keeps the plugin's funder data fresh and that the company reviews the data.